# Questions and answers: beta resources in the Anthropic Python SDK, December 2026

**Does the beta user profiles resource send a beta value on its own?**
It stopped doing so by default in version 2.18.0 (2026-12-07). From that release its fields matched the generally available resource, plus `policy_attestations`. The enrollment URL method stayed.

**What else did beta user profiles gain in 2.18.0?**
The fields `programs`, `enforcement_status` and `enforcement_actions`, a listing filter on enforcement status, and methods to list, retrieve and download eligibility lists.

**Which beta value unlocks `policy_attestations`?**
As of 2.18.0 it was `platform-efs-attestation-2026-11-05`, needed for reads as well as writes. A value under `policy_attestations` is an object, or null when the attestation is being withdrawn.

**Do the eligibility list methods need that value passed in?**
No. They sent it themselves.

**What happened when code kept passing `user-profiles-2026-09-04`?**
The response came back in that older format, and the same was true of `user-profiles-2026-08-18`. The SDK's types as of 2.18.0 do not describe either older format.

**Which other beta resources changed around then?**
Version 2.17.0 (2026-12-03) added a beta analytics list covering projects in the new projects experience, in a release that also introduced the `organization_url_fetch_disabled` error code. Beta telemetry destinations received `delivery_health.traces` in version 2.20.0 (2026-12-10).